`creating-financial-models`, a custom Claude skill in Anthropic's claude-cookbooks repository, specifies six items as the output of its discounted cash flow (DCF) model. They are complete financial projections, free cash flow calculations, the terminal value computation, a summary of enterprise and equity value, the valuation multiples implied, and an Excel workbook containing the full model.